An engineer at a seed supplier, working on a planting-advice chatbot, is about to file a ticket for a public DNS name and a firewall exception. She pasted her cluster's keys into the Claude Console and now worries that Anthropic will try to call the cluster's internal address and fail.

She can skip the ticket. Her Workload Identity Federation (WIF) issuer uses `inline` JWKS mode, meaning the keys for validating signatures are stored on the federation issuer. In that mode, Anthropic only compares `issuer_url` with the `iss` claim of the pod's JWT. It never attempts to reach the URL, so `https://kubernetes.default.svc.cluster.local` works as long as it matches the claim.

For a Kubernetes issuer that is publicly reachable, the setting to use instead is:

```json
"jwks": {"type": "discovery"}
```

Staying on `inline` means she must update the keys herself when the cluster's signing key rotates.